**Q: I was going to create one global `McpServer` at startup for my MCP App. Why would I wrap it in a function and hand that to `createMcpHandler`?**

The function passed to `createMcpHandler` is called once per request, so concurrent requests don't share a server. In a TypeScript MCP App server, you build the `McpServer` inside that function and register the app's tool and resource there too:

```typescript
import { toNodeHandler } from "@modelcontextprotocol/node";
import { createMcpHandler, McpServer } from "@modelcontextprotocol/server";

function createServer() {
  const server = new McpServer({
    name: "My MCP App Server",
    version: "1.0.0",
  });
  // registerAppTool and registerAppResource calls go here
  return server;
}

const handler = toNodeHandler(createMcpHandler(createServer));
```

`McpServer` comes from `@modelcontextprotocol/server` and is constructed with a `name` and a `version`. Pass `createServer` itself to `createMcpHandler`, without calling it.